The Activity Feed of the Compliance API is read with `GET /v1/compliance/activities`. It returns an organization's activity events, and any key carrying the `read:compliance_activities` scope may call it. The cURL request below returns the most recent activity event in the organization:

```bash
curl --fail-with-body -sS \
  "https://api.anthropic.com/v1/compliance/activities?limit=1" \
  -H "x-api-key: $ANTHROPIC_COMPLIANCE_ACCESS_KEY" \
  -H "anthropic-version: 2026-10-21"
```